The degradation map is a table in the config profile contract of the Claude for Manufacturing plugin. Each row lists a config item, the skills that consume it, and what the consuming skill does when the item is missing, which is always "state the limit," never "guess." The `onboarding` skill generates its step 11 gaps list from this table. All twelve of the plugin's skills are built, and the table is the contract they are built against; the profile captures every value listed in it, whichever skill happens to read that value in a given run.